A small radio station's producer writes Ruby scripts and wants one that drafts the morning show intro. The host should be able to start reading the draft on screen as it forms, and the script should print how many tokens the draft used when it finishes.

Streaming in the Anthropic Ruby SDK covers both needs in three steps: open a stream, print its text, then take the final message for usage.

```ruby
stream = client.messages.stream(
  model: :"claude-opus-5-6",
  max_tokens: 64000,
  messages: [{ role: "user", content: "Write a morning show intro" }]
)

stream.text.each { |text| print(text) }

message = stream.accumulated_message
puts message.usage.output_tokens
```

`stream.text` yields text as it arrives from the Claude API. `stream.accumulated_message` waits for the stream to end and returns the message with final usage. The steps cannot be swapped, because `stream.text` yields nothing once the stream is consumed.